**Which model ID and token limit do the workers use in the Cookbook's Haiku sub-agent example?**

The model is `claude-haiku-5-5` (Claude Haiku 5.5) and `max_tokens` is 2048. In the Claude Cookbook recipe "Using Haiku as a sub-agent" (March 13, 2024), the model ID is stored in the constant `MODEL_NAME`, and each sub-agent, a call that extracts information from one quarter's earnings PDF, runs through the Anthropic Python SDK like this:

```python
from anthropic import Anthropic

client = Anthropic()
MODEL_NAME = "claude-haiku-5-5"

response = client.messages.create(model=MODEL_NAME, max_tokens=2048, messages=messages)
```

The `messages` list holds one user message containing the PDF's page images followed by the extraction prompt.